Refreshing a Zoom access token only after a request returns 401 is too late, according to the Zoom plugin's OAuth token lifecycle guide, which marks this pattern as wrong:

```javascript
try {
  await makeAPIRequest(token);
} catch (err) {
  if (err.status === 401) {
    await refreshToken(); // Too late!
  }
}
```

The recommended alternative calls `refreshToken()` once fewer than 5 minutes remain, tested with `expiresIn < 300000`. This is the guide's second best practice, titled "Refresh BEFORE Expiration".